**Q: We want to look at trends across our Dagster+ setup. What does Dagster+ MCP expose for metrics, and at what scopes?**

Four metrics tools come with Dagster+ MCP, the Claude marketplace plugin for Dagster+ deployments:

```
get_asset_metrics
get_asset_selection_metrics
get_deployment_metrics
get_job_metrics
```

Their names point to four scopes: asset, asset selection, deployment and job. The plugin also has `get_deployment_info`, a separate tool from `get_deployment_metrics`, so two tool names refer to the deployment. Spotting trends is one of the plugin's stated uses, since it gives Claude access to run logs and Insights to help you trace failures and see trends.